**Q: Runs of my Claude computer use agent fail now and then, and afterwards I can't work out what it did. Any habits that help?**

Add a log and a pause. Record the action type, params and result of every action so you can trace a run later. Because some applications take time to respond, also wait briefly after acting so the UI can update. In Python:

```python
import logging
import time


def click_and_wait(x, y, wait_time=0.5):
    click_at(x, y)
    time.sleep(wait_time)  # Allow UI to update


def log_action(action_type, params, result):
    logging.info(f"Action: {action_type}, Params: {params}, Result: {result}")
```

Here `click_at` stands for your own click function, and `wait_time` defaults to half a second. Call `log_action` for all actions, not only the ones that fail.